**Retiring a fragile escaping one-liner**

The instructions for a wedding-planning assistant run to several pages with quotes and line breaks. Its developer splices them into each command with `cat` and `sed`, and one stray quotation mark breaks the request.

The Anthropic CLI (`ant`) has `@file` references for this. In a stdin body or a structured flag value, a string that starts with `@` is replaced by the contents of the file it names. Write it quoted:

```sh
ant beta:agents create <<'YAML'
name: Wedding Planner
model: claude-opus-5-6
system: "@./prompt.txt"
YAML
```

There is an exception. A stdin body cannot load a file into some nullable strings inside an object, such as `agent.system` on `ant beta:sessions create`, and the path is sent as text. That object should be passed through the `--agent` flag. Plain scalar flags such as `--system` on `beta:agents` are also unreliable for `@path`.